**Design question: our support bot escalates hard cases to Claude Opus 5.6. Surely the next continue request can simply name the new model?**

It can't. `model` is a fixed field in a Messages API message thread (beta), as is the set of `anthropic-beta` values, and changing a fixed field mid-thread returns a 400 `thread_fingerprint_mismatch`. Escalation means a new thread: send a create request holding the full conversation from your own copy, with `system`, `tools` if you use them, and the new value.

```json
{
  "model": "claude-opus-5-6",
  "max_tokens": 16000,
  "system": "You are a support agent for Acme. Keep replies short.",
  "messages": [
    {"role": "user", "content": "My order arrived damaged."},
    {"role": "assistant", "content": "Sorry to hear that. What is the order number?"},
    {"role": "user", "content": "It's 1042, and this is the second time."}
  ],
  "thread": {"type": "create"}
}
```

Keep the `message-threads-2026-08-12` header, and continue from this response's `id`.